**BotFather token format**

A BotFather token is the credential Telegram's @BotFather returns after a bot is created with `/newbot`. It looks like `123456789:AAH...` and has three parts: a numeric prefix, a colon, and a long string. The whole thing is the token, including the leading number and colon. This is the format expected by the `/telegram:configure` skill in the Telegram plugin of Anthropic's claude-plugins-official repository:

```
/telegram:configure 123456789:AAHfiqksKZ8...
```